A graduate student named Tomasz keeps his analysis scripts in a folder on his lab workstation. He would like a coding session running in the cloud to work with those files and run a few commands there, and he wonders whether that still works after he quits every app on the workstation and heads home.

It doesn't. According to Anthropic's Claude changelog entry of November 30, 2026, Claude Code cloud sessions can work with files and run commands on the user's own computer, but only while the Claude desktop app is open and connected on that computer. For Tomasz, the desktop app has to stay open and connected on the workstation that holds the scripts. If he closes the app there, the condition for local access from the cloud session is no longer met.